**Q: If I set up a recurring "Monday status summary" task in Claude, is its prompt stored under my company's key? And does chatting from my phone change anything? We're on Claude Enterprise with CMEK.**

For scheduled tasks in the unified Claude experience, customer-managed encryption keys (CMEK) cover three things: the task's name, its instructions, and the content of its runs. Your "Monday status summary" title, the prompt you wrote, and what each run contains are all encrypted with your organization's key.

Using your phone doesn't change chat coverage. The unified Claude experience, which brings chat and Cowork together, has its chats encrypted with your key on the web, in Claude Desktop, and in the mobile apps.